**Q: What can a PreToolUse matcher target in Claude Code? Just Bash and file edits, or MCP tools too?**

Both kinds work. PreToolUse, the hook event that runs before Claude Code processes a tool call, matches on tool names. Those include built-in tools such as `Bash`, `PowerShell`, `Edit`, `Write`, `Read`, `Glob`, `Grep`, `Agent`, `Workflow`, `WebFetch`, `WebSearch`, `AskUserQuestion`, and `ExitPlanMode`. Any MCP tool name, meaning a tool supplied by an MCP server, can be matched as well.

One tool is excluded: PreToolUse doesn't fire for `EndConversation`, so a hook on this event never sees that call. `EndConversation` calls skip `PostToolUse` too.